**Code review: Python messages for Linked billing failures**

This pull request adds operator-facing messages to an app that uses Linked billing, a Claude API beta in which customers link their organizations and are charged for the requests the app bills to them. The helper takes an error code that the caller has already extracted.

```python
HINTS = {
    "access_denied": "Edit 'Who can link' to allow this person.",
    "user_profile_billing_not_authorized": "Connection ended.",
}

def hint(code: str) -> str:
    return HINTS.get(code, "Unknown error.")
```

**Comment 1: the first hint suggests something impossible.** Until the app is live, **Who can link** stays at **Test users only** and can't be edited. The approval page refuses anyone missing from the **Test users** list, and our app gets `access_denied` if that person comes back. The hint should say to check the list.

**Comment 2: name a likely cause.** Removing a test user ends every connection to the app that the person approved. New requests billing those organizations typically stop within about 10 seconds and are refused with `user_profile_billing_not_authorized`. While a live app's change is under review, an affected connection can belong to a customer's organization.

**Comment 3: a 401 case is missing.** A request carrying the ended connection's access token can get `401 authentication_error` instead.

**Comment 4: cover our own link.** A test user may link the organization that owns the app until it's live. If Anthropic has limited that organization to billing customers, the link works only in **Testing**, and requests billed through it get `linked_billing_required` after publishing.

```python
HINTS = {
    "access_denied": "Check the Test users list.",
    "user_profile_billing_not_authorized": "Check whether the approving test user was removed.",
    "authentication_error": "The token's connection may have ended.",
    "linked_billing_required": "Check for a link to our own organization.",
}
```